# Worked example: turn-scoped reminders and an effort change on Claude Opus 5.5

A coding agent on the Claude API runs Claude Opus 5.5 with thinking on and two betas: `mid-conversation-system-clear-at-2026-08-21` for one-turn reminders and `mid-conversation-output-config-2026-07-01` for per-message effort. After two tool calls, `messages` looks like this, with content blocks abbreviated:

```json
"messages": [
  {"role": "user", "content": "Fix the failing test."},
  {"role": "assistant", "content": [ /* tool_use */ ]},
  {"role": "user", "content": [ /* tool_result */ ]},
  {"role": "system", "content": "Keep edits small.", "clear_at": "next_user_message"},
  {"role": "assistant", "content": [ /* tool_use */ ]},
  {"role": "user", "content": [ /* tool_result with cache_control */ ]},
  {"role": "system", "content": "Keep edits small.", "clear_at": "next_user_message"}
]
```

The first reminder had its single turn and is now cleared. It adds no input tokens but still counts as part of the prefix that prompt caching matches, so the agent keeps it and appends a fresh copy after the newest tool result. (Lacking the beta, the agent would place a `text` block after the `tool_result` blocks in that user message and likewise retain old copies.)

The breakpoint, `"cache_control": {"type": "ephemeral"}`, sits on the last user turn. On the reminder itself it would produce a 400, because `clear_at` messages are not cache-eligible.

Later the agent changes effort by appending a `role: "system"` message with `content: []` and `output_config: {effort: ...}`. If that message lands after a turn of only `tool_result` blocks, the change waits for a user turn with new input. Alone, the message is accepted anywhere, though it belongs after everything already sent and should stay put. Beside a system message with content, such as a reminder, both must follow the placement rules: come after a user message (or an assistant message ending in server-tool use), be last or precede an assistant turn, and never be `messages[0]`.